**Per-request proxy rules from a pinned script**

A proxy auto-configuration (PAC) script at an address like `http://wpad.example.com/proxy.pac` is used in three ways by Claude Desktop on 3P. The desktop app runs it on every request. The Claude Code engine, called the agent, gets just one proxy: the one the script returns for the inference endpoint. The sandboxed shell on macOS and Windows receives its own copy at sandbox start and applies the rules to each request. Administrators pin such a script by putting its `http://` or `https://` URL in the managed key `egressProxyPacUrl`, available from Claude Desktop 1.44121.1.